Applications that use computer use and move to Claude Opus 5.6 (`claude-opus-5-6`) can't keep an earlier computer tool version, since a request that declares one can fail with a 400 error. If the starting model is Claude Sonnet 5 or Claude Opus 4.1, 4.5, 4.6, 4.7, 4.8, or 5, the agent loop changes as well. The declaration that Claude Opus 5.6 requires in Messages API requests is the `computer_toolset_20260801` toolset.